**Making a group visible beyond admins**

Regular members of a Claude Enterprise organization don't see a group by default, because groups start out on admin surfaces only. To let members share projects, skills, or plugins with it, an admin turns on "Share resources with this group." To reveal the names and email addresses of those who belong, the option is "See group members." To make it findable by name while membership, spend limits, and role assignments stay unexposed, the option is "Discover this group." Together these form the group's Visibility settings.